A procurement manager at a trading firm that runs a proprietary strategy has been told to find out how to get Claude hosted in the firm's own data center. She needs to know whom to approach and whether location matters.

The offering is Claude via AWS AI Factories, a dedicated deployment that AWS builds and operates at the customer's site. Location does matter, because it is available in approved geographies. To get started, customers contact their Anthropic account team. Anthropic directs customers to raise it for workloads where regulatory, security, or data sovereignty rules require data to stay in their data center. The manager's first move is therefore a conversation with the firm's Anthropic account team about the workloads that fit that description.